If a project involves memory tasks, vision, knowledge work or agentic work with a long horizon, it falls within the four areas where one Claude model is particularly strong: Claude Opus 4.8. A developer checking whether the model suits an application can compare the workload against that list, for example by noting that an agent running over a long horizon matches one of the named strengths.